**Q: I've got several explanations of the same topic from Claude. What should I ask to judge the content itself?**

Judging the content is Product Discernment, the evaluation of an AI output's quality. For comparing Claude's explanations of a topic you know well, Claude Academy's AI Fluency Framework Foundations course suggests three questions:

- Which explanation contains the most accurate information?
- Are there any factual errors or misconceptions?
- Is the level of detail appropriate for someone learning about this topic?

The first question compares the explanations with one another, and the second looks for mistakes inside each one. The third is measured against a learner's needs, so judge the amount of detail from the position of someone still learning the subject.